**Comparing the Intuit QuickBooks plugin with the older Intuit QuickBooks connector**

The Claude changelog of December 7, 2026 described two ways of working with QuickBooks in Claude and listed tasks for each. The Intuit QuickBooks plugin is the new integration, and the Intuit QuickBooks connector is the older one that it replaces.

| | Intuit QuickBooks plugin | Older Intuit QuickBooks connector |
|---|---|---|
| Status | New | Retiring |
| Catching up on the books | Categorize transactions, match them with invoices and bills, reconcile accounts with bank statements | Not among the tasks listed |
| Other listed tasks | Manage bills, see which customers owe money, check whether payroll can be covered, pull profit and loss or cash flow | Send invoices, estimates and payment links; get reports, bills, customers, payroll and loan details |

The changelog introduces the plugin through bookkeeping catch-up. A user can have transactions categorized, pair those transactions with invoices and bills, and reconcile accounts against bank statements. Bill management, a view of customers who owe money, a payroll coverage check, and profit and loss or cash flow figures come with the plugin as well.

The connector's tasks carry a time limit. According to the changelog, it leaves Claude Marketplace on December 22, 2026, and stops working in January 2027. Sending invoices, estimates and payment links through it, or retrieving reports, bills, customers, payroll and loan details, remains possible only until it stops working.